The `created_at` bounds on the Claude Platform Compliance API local session list (`GET /v1/compliance/apps/sessions/local`) are compared with each other when both are supplied. The upper bound (`created_at.lt` or `created_at.lte`) must be after the lower bound (`created_at.gte` or `created_at.gt`). Equal values pass only for `created_at.gte` with `created_at.lte`. Otherwise the 400 `invalid_request_error` names both parameters, for example:

```text
created_at.lt must be strictly after created_at.gte.
created_at.lte must be at or after created_at.gte.
```

Send a later upper bound, or omit one bound.